**Keeping a Claude Code approval when moving between worktrees**

Someone who approves an action while Claude Code is running in one git worktree usually wants that approval to hold in later sessions and in the repository's other worktrees. That persistence came with version 2.1.211 of Claude Code on July 15, 2026. The release achieved it by changing the save location of "always allow" permission rules to the root of the repository.